`claude-opus-5-6`, like the other models that the MCP connector (beta) of the Messages API supports, chooses among many Model Context Protocol (MCP) tools by their names and descriptions. Clear, specific descriptions improve the accuracy of that choice. At the scale of dozens of tools across several servers, consider enabling `defer_loading` together with the Tool search tool, so that each query surfaces only the relevant tools.

```json
{
  "type": "mcp_toolset",
  "mcp_server_name": "mcp-server-2",
  "default_config": { "defer_loading": true }
}
```